**An error from the Claude API told me to "enable thinking." Enable it how? And I never sent `disabled`, only `between_tools`.**

In the errors about turning thinking off, "enable thinking" means adaptive thinking. You get it by leaving `thinking` out of the request, or by sending:

```json
{"thinking": {"type": "adaptive"}}
```

As for the second point, the phrase "thinking is disabled" in these messages includes `"between_tools"`, the type that Claude Sonnet 5.5 uses to turn thinking off. A request with `between_tools` counts as having thinking disabled, even though the word `disabled` isn't in it. All of these errors arrive as 400 `invalid_request_error` responses.